Choosing the right identifier for Claude Haiku 5.5 starts with the platform that serves the request. Calls through Amazon Bedrock (bedrock-runtime) name the model `global.anthropic.claude-haiku-5-5`, while Amazon Bedrock uses `anthropic.claude-haiku-5-5`. Claude Platform on AWS takes no prefix, and neither do Microsoft Foundry, the Claude API, or Claude Models on Google Cloud, whether Anthropic managed or Google managed. All of those use plain `claude-haiku-5-5`.